**Which agent steps don't need Claude at all?**

*Question from a beginner:* My agent on the Claude API has the model convert dates to another format, look up a product by its SKU, and total some prices. It works, but it's slow. Is that a normal way to build it?

**Answer:** All three steps can leave the model. A format conversion, a lookup by key, and arithmetic that your application can do need no model call. Write them as ordinary application code and those calls disappear from the agent loop. That helps because each call pays its own time to first token, the wait before output begins. Go through the loop step by step and mark the ones your code could complete directly. Rerun your eval after moving them.